Early finishers in every tier get one identical task, printed on each worksheet under "If you finish early", and the teacher sees that same task in the plan. A single line meant only for the teacher accompanies it there, explaining when to use the task and why it calls for genuine English language arts thinking. The `k12-lesson-differentiation` skill builds this under the Anchor Activity heading of its ELA plan, using the block `from_shared: anchor_activity` so that plan and student materials carry the same wording.